Looking in Claude Console for a place to create a Compliance Access Key leads nowhere, because these Compliance API keys come from **Organization settings** in claude.ai. One organization in every Claude Enterprise tenant is also missing from `platform.claude.com`. It runs no workloads, has no Claude API keys or Admin API keys, and centralizes identity, SSO and SCIM for the organizations under it. This is the tenant's parent organization.